When a user says "Assess medical necessity", "Generate PA decision", "Review this PA request" or "Process prior authorization for [procedure]", the request matches the description of a skill in Anthropic's GitHub repository anthropics/healthcare. PA here means prior authorization, and the skill is `prior-auth-review-skill`. A payer reviewer can also call it directly by name:

```
Use the prior-auth-review-skill
```